While cleaning up an inherited research assistant, Noor finds a line that caps how many tokens Claude may spend reasoning before it answers. She is upgrading the project's dependencies and wants to know whether to carry the line forward:

```typescript
const options = { maxThinkingTokens: 8000 };
```

The project uses the TypeScript Agent SDK, and `options` is passed to `query()`. The `maxThinkingTokens` option is a number, `undefined` by default, that sets the maximum tokens for the thinking process. It is deprecated, and the replacement is the `thinking` option on the same `Options` object. Noor should move this configuration to `thinking` and avoid copying `maxThinkingTokens` into new code.

A related control is `effort`, which accepts `'low'`, `'medium'`, `'high'`, `'xhigh'`, or `'max'`. It controls how much effort Claude puts into its response and works with adaptive thinking to guide thinking depth.